Felix keeps a browser tab open next to his terminal and flips to it all day to see whether a teammate has reviewed his GitHub changes.

Claude Code shows this in its footer. When he works on a branch with an open pull request, the footer carries a clickable link such as "PR #446", and the color of its underline gives the review state:

| Underline | State |
| :- | :- |
| Green | Approved |
| Yellow | Pending review |
| Red | Changes requested |
| Gray | Draft |

To open the pull request in his browser, Felix uses `Cmd+click` on macOS or `Ctrl+click` on Windows and Linux. The badge disappears once the pull request merges or closes. PR status for GitHub repositories needs a GitHub token, such as the one that `gh auth login` saves for github.com.